One prompt in the Claude Code Migration Kit from Anthropic carries a warning: what it produces is a draft to debug until some future run tries it out. None of the kit's test runs used it, and its "validate against broken code" step is both new and unrun. Its job is to construct the judge ahead of Step 1 by sorting tests into categories, making them portable under adversarial review, and checking the result against the original as well as intentionally broken code. The run notes identify it as `prompts/00b-judge-setup.md`.